MCP tunnels come with one early decision: Claude Platform or Claude Enterprise. A tunnel is Claude's path to a Model Context Protocol (MCP) server inside your private network, and you choose the product in which you want to use that server. Pick Claude Platform, where tunnels are a research preview, for apps and agents built with the Messages API or Claude Managed Agents. Pick Claude Enterprise, where tunnels are available, for organization members working in claude.ai.